The security baseline in the Zoom plugin's React Native Video SDK setup guide consists of three rules. The Video SDK secret is kept out of the mobile app. JWTs (JSON Web Tokens) are short-lived and issued per session or user context. Incoming session inputs are validated server-side. The Zoom plugin is a partner-built plugin in Anthropic's knowledge-work-plugins GitHub repository.